**Q: Claude Code just printed `Concurrent subagent limit reached`. I guess I've used up my subagents for this session and need to restart?**

A restart isn't needed. The message refers to a cap on subagents running at the same time in a session, and Claude can start more subagents after the running ones finish.

From Claude Code v2.1.349, that cap defaults to 64 on a machine with more than 4 GB of memory and to 32 on a machine with 4 GB or less. If you want a different cap, set `CLAUDE_CODE_MAX_CONCURRENT_SUBAGENTS` to a positive whole number.